Extended and adaptive thinking are two Claude API thinking modes that differ in who sets the amount. With extended thinking, the developer picks a token budget: `thinking: {type: "enabled", budget_tokens: N}`. Adaptive thinking takes no budget: `thinking: {type: "adaptive"}` lets Claude determine when and how much to think. In Anthropic's evaluations, adaptive thinking reliably performed better. Claude 4.5 and earlier models can't use it, so applications on them keep extended thinking until they migrate to a more recent model.